Late on a weekday, a clinic student has a clean-looking letter to a client on screen and wonders whether it can go out as is. The `/ramp` onboarding skill in the legal-clinic plugin of Anthropic's claude-for-legal repository teaches a clear answer: "Every output is a starting point." If something reached a client or a court without the student reading it critically, something went wrong. This is the first verification habit in Part 4 of the walkthrough. It fits the plugin's design, in which the plugin handles formatting and first drafts, the student does the analysis, and the supervising professor reviews the work. The student therefore reads the letter critically, decides what to change, and sends it through the clinic's review process.